**Writing down project rules for Claude Code**

A team can state its working rules for Claude Code in a CLAUDE.md file kept at the project level. In one illustration, four rules appear: run `npm test` before every commit, write new modules in TypeScript, name API routes after the pattern `/api/v2/tasks/{resource}`, and keep API keys and database credentials out of committed code. The values belong to the sample project in Anthropic's guide "Scaling agentic coding across your organization", where they are listed under `## Claude Code Guidelines`.